Supervision routing in the `status` skill, part of the legal-clinic plugin in Anthropic's claude-for-legal repository, treats client and internal summaries differently. A client-facing update, produced with `/legal-clinic:status client`, is usually a flag trigger, meaning it gets flagged under the clinic's supervision workflow, because it counts as client communication. An internal status, produced with `/legal-clinic:status internal`, gets no flag, since it is going to the supervising professor anyway.